`CMA_STORE__CREDENTIALS_ENCRYPTION_KEY` is the only way to provide `store.credentials_encryption_key` to a self-hosted Claude Managed Agents server, because the setting is environment only: the server doesn't start if the key appears in its settings file. The value is 32 random bytes in base64, and it encrypts the credentials stored in the database under `store.backend: postgres`. The Docker Compose and Kubernetes installs set it. Without it, the server doesn't start unless `store.allow_unencrypted_credentials` is `true`.